**Can a podcast show-notes tool be tried on Claude without a rewrite?**

The two people behind a show-notes generator want to know whether Claude writes better episode summaries from their text transcripts. Their code depends on an official OpenAI SDK, and they have one afternoon for the experiment.

Anthropic's OpenAI SDK compatibility layer suits this. With a few code changes, the existing OpenAI client sends its requests to the Claude API and a Claude model answers. The changes are a new base URL, a Developer API key from the Claude Console, and a Claude model name such as `claude-sonnet-5-6`.

The layer exists mainly for testing and comparing model capabilities. For most use cases it is not regarded as a long-term or production-ready solution, so the pair should treat it as an evaluation tool. If the summaries win them over, the native Claude API offers the best experience and the full feature set.